A sweep of an LLM eval across models and parameters involves picking a grid of configurations, recording metrics for each cell of that grid, plotting the results, and ending with a recommendation of one sentence. In the eval-audit-and-sweep skill from Anthropic's cwc-workshops repository, guidance on all four is in the Phase 2 reference, `references/sweep.md`. Claude is to read it before acting, and it points to harness-specific companions where there are any.